Accepting the code execution tool and letting executed code call a request's other tools are two distinct abilities on the Claude API. Claude Haiku 4.5 has the first without the second, so the Models API gives it `true` for `server_tools.code_execution.supported` and `false` for `code_execution.supported`. A developer planning programmatic tool calling, where code running in the tool invokes the other tools in the request, should therefore read the top-level `code_execution` capability instead of the entry under `server_tools`.